**Which tools would Claude have for Gem projects if I connect the Gem plugin? I want to know the exact names before I try it.**

Four of the tools in the Gem MCP concern projects. The Gem MCP is the connection between Claude and Gem recruiting data, listed as a plugin in the Claude marketplace on claude.com. Its project tools are `get_project`, `save_project`, `archive_project` and `edit_project_enrollment`. As the names indicate, they get a project, save one, archive one and edit a project's enrollment. Sequences have a parallel tool with a similar name, `edit_sequence_enrollment`, so the project version is the one with `project` in the middle.